**I'm on Claude Pro, so Fable is half price in usage terms during the 2026 holiday promo like everything else, yes?**

No, not on Pro. On Pro and on standard seats, Fable still runs on usage credits, and the Holiday 2026 usage promotion doesn't cover usage credits. Fable use does count half on other plans: Max, Ultra, and premium seats on Team and seat-based Enterprise plans. The offer runs from December 21, 2026 at 11am PT to January 3, 2027 at 4pm PT. On an eligible Pro account, the rest of what counts toward your five-hour and weekly limits still counts half as much during that window.